A test-data vendor produces huge synthetic customer-service transcripts and lets clients choose which Claude model writes them. The order form has a "very long output" checkbox, currently enabled only for Claude Sonnet 4.6 because that is the one model the developer tried.

The feature behind that checkbox is the `output-300k-2026-03-24` beta header on the Message Batches API, which allows up to 300k output tokens. Eight other models support it alongside Claude Sonnet 4.6:

- Claude Opus 4.6, Opus 4.7, Opus 4.8, Opus 5 and Opus 5.5
- Claude Sonnet 5 and Sonnet 5.5
- Claude Haiku 5.5

The developer can enable the checkbox for these nine models and submit those orders as batches with the header attached. The 300k allowance is a beta capability of the Message Batches API and does not describe the synchronous Messages API limit.